**Q: I passed another organization's ID to the plugin marketplaces data source and got a 404. Why?**

The likely cause is the kind of key you used. With the `anthropic_beta_plugin_marketplaces` data source in the Anthropic Terraform provider, only a `read:org_audit` or `read:compliance_org_data` key created for all of a parent organization's linked organizations can point `organization_id` at a different organization, and then only at a child of that parent. Any other key may pass only its own organization's ID, and naming another organization returns a 404.

A separate rule covers a key with no organization of its own: it must always pass `organization_id`, although the argument is otherwise optional.